Researching a legal question in the abstract differs from deciding how the law would resolve a particular set of facts. A user can ask about the elements of a claim, but asking which causes of action a client could bring, or whether the client's facts state a claim, crosses that line. Only the abstract kind of question is intended for the CoCounsel Legal plugin, which runs Westlaw Deep Research in Claude.